**Questions and Answers on Costing Crypto Assets with tres-cost-basis**

*Which requests is the skill written for?*
The tres-cost-basis skill in the TRES Finance plugin for Claude Code is intended to trigger on topics such as tax lots, inventory lots, COGS, realized or unrealized gains, impairment, reevaluation, fiat value overrides and spec-ID rules. Financial issues, including negative balance and missing fiat, also qualify. A user can simply say "calculate cost basis".

*What does "change strategy to LIFO" ask for?*
LIFO is last-in, first-out, which disposes of the most recently acquired lots first. Its counterpart is FIFO, first-in, first-out, where the earliest lots go first. The skill calls FIFO the most common method.

*Is there a method based on an average?*
AVG uses the weighted average cost across all lots.

*Which strategies target gains or losses?*
MAX_GAINS maximizes realized gains by disposing of the lowest-cost lots first. MAX_LOSSES takes the highest-cost lots first to maximize realized losses, and the skill notes that it is useful for tax-loss harvesting.

*What suits an organization that uses impairment write-downs?*
FIFO_IMPAIRMENT is offered for that case. It is FIFO with impairment accounting support.

*Beyond viewing or changing the strategy, what can the skill do?*
It can check calculation status, trigger a recalculation and display per-asset cost basis results. Further operations include reviewing financial issues, managing reevaluations and impairments, setting bulk fiat prices, configuring spec-ID lot disposal rules and exporting cost basis reports.